**Keeping schema retrieval relevant in a growing database**

As a database grows, a system that retrieves schema details for Claude to write SQL from must keep finding the most relevant and current tables. Real query activity is one signal. Tables that fall below a chosen number of queries within a chosen period can be left out of the lookup, and the tables used most often in production can be placed first. "Text to SQL with Claude," a Claude Cookbook guide from September 23, 2024, proposes these for Retrieval Augmented Generation (RAG) under the names recent usage filter and query frequency ranking.